**Sorting failures in a veterinary notes worker**

A veterinary clinic's background worker condenses visit notes with the Claude API. Its developer needs a rule for each failed call: put the job back in line, or mark it dead. So far every failure goes back in line.

Three status codes call for a retry: 429 (`rate_limit_error`, too many requests), 500 (`api_error`, an Anthropic service issue) and 529 (`overloaded_error`, the API is temporarily overloaded). Codes 400, 401, 402, 403, 404 and 413 are not retryable, so the worker should mark those jobs dead.

One kind of 429 also stays out of the line. When the usage tier's monthly spend cap is reached, retries fail until access resumes. That response has no `retry-after` header, and on the Messages API its `error.details.error_code` is `enforced_spend_limit_reached`. The worker should check for that value before requeuing a 429.